**Isn't raw tool JSON legacy at this point? A friend told me nobody on the Claude API types out `input_schema` anymore.**

Your friend is describing the beta Tool Runner in Python, TypeScript, Java, Go and Ruby, which generates schemas from code. The raw format, with `name`, `description` and `input_schema`, is still written by hand in three situations. One is the manual tool-use approach, where you work without the Tool Runner. Another is any SDK that has no tool runner support. The third is PHP's `BetaRunnableTool`, which pairs a run closure with a schema that you author yourself. A hand-written definition looks like this:

```json
{
  "name": "get_weather",
  "description": "Get current weather for a location",
  "input_schema": {
    "type": "object",
    "properties": {
      "location": {"type": "string", "description": "City and state, e.g., San Francisco, CA"}
    },
    "required": ["location"]
  }
}
```